**My agents all saved without errors, so their inference geography settings must agree. Why does creating a session with an override now fail?**

Saving isn't the only time the check happens. Claude Managed Agents (beta) validates inference geography when the agent is saved, and again when a session-create override changes any of the pins. The pin is `inference_geo` in the `model` of an agent definition. The rule is all or nothing: the agent and every agent in `subagents.predefined_agents` or `workflows.predefined_agents` pin the same geography, or none of them pins one. If your override leaves the pins mismatched in either list, the request is rejected with a 400 validation error. These lists belong to the `multiagent_20261001` type, not offered on Amazon Bedrock.